The value `2026-10-21` appears as a request header in Anthropic's example calls for removing a workspace from a telemetry destination's list, that is, `DELETE /v1/organizations/telemetry_destinations/{destination_id}/workspaces/{workspace_id}` on the Claude API. The header that carries it is `anthropic-version`. Its type is string, and this endpoint marks it as optional. In curl it is written as `-H 'anthropic-version: 2026-10-21'`.